Yusuf, a data engineer, has filled in the config and sample data for his new workshop agent in `02-breakouts/my-agent`. He wants to see it produce its first output and isn't sure what to type in the terminal.

Anthropic's agent-sdk-workshop repository runs a breakout, meaning a workshop agent for one use case, with the `./workshop breakout <name>` command. For the breakout in `02-breakouts/my-agent`, the name is `my-agent`:

```bash
./workshop breakout my-agent
```

Yusuf uses this command twice over. He puts it in the "How to run" part of the breakout's `README.md` so attendees know how to start the agent, and he runs it himself during testing, when he works through all of his test prompts and checks that the starting config works.